The Sales Navigator Guide plugin by Khalid Saidi, listed in the Claude marketplace, covers six areas of LinkedIn Sales Navigator: prospecting, lists, messaging, CRM integrations, admin and billing. Its listing says this coverage is drawn "from paraphrased notes on its help articles," meaning notes that restate Sales Navigator's help articles in other words. The plugin presents itself as an independent guide and has no affiliation with LinkedIn.